# How to turn off the Compliance API and remove its Terraform resource

These steps apply to an organization that uses `anthropic_compliance_settings`, the resource in the Anthropic Terraform provider (anthropics/terraform-provider-anthropic, in public beta) that sets whether the Compliance API is on. The order of the steps matters, because destroying this resource only removes it from the Terraform state, which is Terraform's record of what it manages. The setting in the API does not change.

**1. Weigh the loss first.** With the Compliance API turned off, activity recording stops. Events that are missed cannot be recovered afterward.

**2. Edit the `state` argument.** This is the resource's only required argument, and it is the switch for the Compliance API. It should not be confused with the Terraform state. It offers two optional nested attributes, `enabled` and `disabled`, and since neither contains fields, each takes an empty pair of braces. Replace `state = { enabled = {} }` with the disabled form:

```terraform
resource "anthropic_compliance_settings" "example_compliance_settings" {
  state = { disabled = {} }
}
```

**3. Apply the change.** Applying `state = { disabled = {} }` is the step that turns the Compliance API off, and it has to happen while the resource is still in the configuration.

**4. Remove the resource.** After the disabled value has been applied, destroy the resource. It leaves the Terraform state, and the API setting stays as step 3 left it.

If steps 2 and 3 are skipped for a resource that was set to `enabled`, the resource disappears from the Terraform state and the Compliance API remains on.